A policy analyst at a health plan wants links to Medicaid billing manuals for every state and would rather not hunt them down by hand in one long sitting. The fraud-detection skill in Anthropic's healthcare plugin (GitHub repository anthropics/healthcare) has instructions for this job in `state-policy/CRAWL.md`. They are loop instructions, called from `/loop` and self-paced, so the work proceeds in repeated passes called ticks. Each tick handles exactly one state. Claude discovers that state's Medicaid provider-policy index page, scrapes the policy-PDF links from it in Chrome, writes a `<state>.json` config, and flips the state's row in the `STATES.md` checklist. The analyst ends up with one config file and one checked row per completed state.